`image_file.id` links the two steps of asking Claude about a picture through the Claude Files API in Python. `client.files.upload` stores the PNG and returns an object with that ID, and `client.messages.create` then cites it in an `"image"` block beside the text question.

```python
image_file = client.files.upload(
    file=("photo.png", open("photo.png", "rb"), "image/png"),
)

response = client.messages.create(
    model="claude-opus-5-6",
    max_tokens=16000,
    messages=[{
        "role": "user",
        "content": [
            {"type": "text", "text": "What's in this image?"},
            {"type": "image", "source": {"type": "file", "file_id": image_file.id}},
        ],
    }],
)
```

SDK 0.124.0 or later is needed, with no beta header. The Files API is absent from Amazon Bedrock and Google Vertex AI.